**Why a finished background job never gets reported**

One cause of a lost result is a tool loop that quits as soon as Claude stops calling tools. With async tools on the Claude API, Claude is free to answer the user, or summarize one completed call, while another call is unfinished. That response is a normal step in the conversation, and the loop has to carry on until every call has ended. The response can be recognized by its `stop_reason` of `end_turn` and its lack of a tool call.